A HubSpot contact usually has an empty `company` field, and its `industry` and `numemployees` fields are almost never populated, according to the HubSpot reference for the lead-triage skill in Anthropic's small-business plugin. Judging company fit from the contact is therefore a last resort, reserved for leads with no associated company whatsoever. For every other lead, the skill fetches the company record linked to the contact and reads `name`, `industry` and the exact headcount in `numberofemployees`, turning to `hs_employee_range` when that headcount is empty.